`https://login.example.com/oauth2/token?tenant=north` is the address that a staffing agency's developer copied from a working script. Claude Tag's credential request is refused when it contains that URL.

The query string is the problem. In the Claude Tag API (a beta for Claude Enterprise organizations only), an `oauth2_jwt_bearer` credential requires `token_endpoint`, the HTTPS URL that exchanges the signed JSON Web Token for an access token. That URL can't have a query, a fragment, a username or an IP address. The agency needs a form such as `https://login.example.com/oauth2/token`.

The developer can also leave `login.example.com` out of `allowed_hosts`, the list of hosts that get the credential. Claude Tag makes the exchange request itself, and Claude doesn't send it. The list needs only the hosts that Claude calls, such as the agency's shift-planning API.